**`verify_mandates`: the first check in the fraud-review agent**

`verify_mandates` is a custom tool of the Claude Cookbook's fraud-review agent on Claude Managed Agents. It verifies an AP2 (Agent Payments Protocol) mandate, the signed credential proving a user authorized a payment. Because the agent reviews agent-initiated payments, it calls this tool before any behavioral analysis and acts on the verdict: valid, constraints-satisfied, and double-spend. ES256 JWT signing and verification stay encapsulated in the Python module `ap2_mandates.py`. Signed mandates and receipts are stored in MongoDB alongside the transactions.